**Can I resend a refused Claude request to whichever model I like?**

*Quick one. Claude refused, and I want to try a totally different model. Will the API stop me?*

It won't, provided the retry carries no fallback credit token. A plain retry without a token can go to any model. Claude Platform restricts the choice in exactly two cases: each entry in a `fallbacks` list, and a retry that redeems fallback credit. In both, the target has to be a permitted fallback model of the model you requested. If you asked for Claude Opus 5, for instance, the one permitted model is `claude-opus-4-8`, so a list entry or a credit redemption must name it. Sending the request elsewhere is fine once you leave the token off.